**Q: Spotify already had a system for changing code across thousands of repos. As someone who has written plenty of codemods, I'm curious where it fell short before they added Claude.**

The limit was how transformations had to be written. In Fleet Management, Spotify's framework for applying code changes across many repositories at once, each transformation required engineers to write a deterministic script using abstract syntax tree (AST) manipulation or regex patterns. According to Anthropic's case study, that approach demanded specialized expertise, which kept most automated changes to simple modifications. Complex semantic migrations, the kind that require understanding context and making judgment calls, remained manual and labor-intensive. Spotify wanted to automate transformations that depend on the meaning of code and not only its structure, and it integrated the Claude Agent SDK in July 2025 for that purpose.